**Q: Using async tools with Claude. A report job is still going and I got an empty `end_turn` reply. Should I nudge it with "Please continue"?**

Hold off on that prompt. The "Please continue" message is a last-resort remedy for empty Messages API responses, and it isn't meant for a moment when an async tool call is still running. Follow the async tool procedure for empty responses instead.

With async tools, you can answer a tool call with `status: "running"` before the work is finished. Claude can then end its turn with `stop_reason: "end_turn"` while that call is still outstanding, so `end_turn` alone doesn't show that everything is done. Keep track of your report job and send that call's result once it's ready.